ML-DSA-65 is the algorithm of a key whose hash appears on checkpoints of the Access Transparency transparency log (beta) signed from February 5, 2027. A checkpoint is the signed statement that commits to the log's entries. When `axt-verify` lists the key hashes on a checkpoint after a signature failure, that hash can be among them. It cannot account for the failure unless the release you run has the ML-DSA-65 key built in.